`login_scopes` lists the scopes that terminal login requests on a self-hosted Claude Managed Agents server, and its default is `[openid]`. The field sits in an `auth.issuers` entry, which describes one OpenID Connect issuer, and it needs `login_client_id` to be set. That companion field holds the client ID of the application that terminal login uses and has no default. Only one issuer in the list can set `login_client_id`.

```yaml
login_client_id: cma-terminal-login
login_scopes: [openid]
```